**Making one built-in tool available or unavailable to Claude**

Whether Claude can use a particular built-in tool in a Managed Agents agent can be decided tool by tool, taking precedence over the `default_config` setting. Add an override for the tool to `configs` in the `agent_toolset_20260401` entry of `tools`, and give it the `enabled` field. That field is optional and accepts true, false or null. The configuration is sent through the beta Create Agent endpoint of the Claude API, `POST /v1/agents`, with `anthropic-beta: managed-agents-2026-04-01`.

```json
{"name": "read", "enabled": true}
```